`enforceConsoleSignInOrgList` is a Claude Desktop key for third-party (3P) deployments that can be set only in a device profile. It was added in v5.11492.0 (2026-11-12). When it is on and `forceLoginOrgUUID` is set, only listed organizations can use Claude Console sign-in, so the Console organization's ID must be added first. When it is off or unset, other organizations still work, with a log warning. From this release, the block that had been announced earlier needed this key.